Claude Opus 5.5 shows how an upgrade saves money when the older model already solves most tasks. On Anthropic's SWE-bench Pro subset, it solved 92.8% of tasks at its default effort, `medium`, while Claude Opus 5 solved 91.9% at its own default, `high`. The scores are about the same, yet Claude Opus 5.5 cost 78% less per solved task. With pass rates this close, the cost of each attempt is what decides the saving.